Priya builds the back end for a furniture shop's support desk. She already has a running agent conversation and holds its ID in a variable, but she doesn't know where her server should deliver the customer's next line.

The Send Events endpoint of Claude Managed Agents, a beta part of the Claude API, does this job. An event is an input such as a user message, and a session is the conversation that receives it. The endpoint is `POST /v1/sessions/{session_id}/events`, so the session's ID goes into the URL path rather than the body. On the Claude API, with her ID in the shell variable `SESSION_ID`, Priya's server posts to:

```
https://api.anthropic.com/v1/sessions/$SESSION_ID/events
```

Each customer's message reaches the right conversation because the path names the target session. Claude Platform on AWS and Google Cloud (Anthropic managed) use different base URLs for this endpoint.